**Q: We run Claude Code in the terminal through Amazon Bedrock. I heard the progress summaries for subagents got lighter on tokens. Is that accurate, and does it apply to us?**

It is accurate, and your setup is covered. Claude Code 2.1.327 changed how subagent progress summaries are written in terminal sessions on three providers: Amazon Bedrock, Google Vertex AI and Microsoft Foundry. The summaries are now written from short notes, not from the whole conversation. According to Anthropic's changelog, this uses far fewer tokens, though it gives no figure for the saving. The change is stated for terminal sessions on those three providers specifically.